Pasted into a team chat is an old gist that lets Claude ask for terminal commands, and the developer of a new translation-memory cleaner is about to copy it. The gist declares `bash_20241022`, an earlier version of the Claude API's bash tool, and three limits make it the wrong starting point. It works with one model only, the October 2024 Claude Sonnet 3.5, which is retired. Each request must carry the header `anthropic-beta: computer-use-2024-10-22`. The SDK also offers it solely through its beta namespace.

New integrations should declare the current version instead:

```python
tools=[{"type": "bash_20250124", "name": "bash"}]
```

With `bash_20250124` in a Python `client.messages.create` call, no beta header is required, and every model from the retired Claude Sonnet 3.7 onward accepts the tool, all current Claude models included.